A support-tools developer at a travel company is building an internal dashboard with a button that takes a person out of the company's organization. Her error handler treats every HTTP 403 as one case, and she wants the dashboard to tell them apart.

The button calls the Claude API's Remove User endpoint, `DELETE /v1/organizations/users/{user_id}`. This endpoint has two error codes of its own that arrive with HTTP status 403:

- `api_key_requester_unconfirmed`
- `sandbox_egress_restricted`

Because both share the same status, the status alone cannot show which one occurred. The code is found in the response body as the value of `error.details.error_code`. She has the dashboard read that value and display it beside the 403. Remove User can also return the general HTTP errors, so her handler keeps a default case as well.